**Inference hooks only apply to chats in claude.ai, right? Our developers work mostly in Claude Code.**

No, the coverage is wider than claude.ai. Inference hooks, the beta feature Anthropic announced on August 5, 2026 for Enterprise organizations, cover governed prompts in three places: claude.ai, Cowork, and Claude Code. The feature holds each governed prompt until your organization's AI security server returns an allow or deny verdict. A governed prompt from one of your developers in Claude Code therefore waits for the server's verdict, just as a governed prompt in claude.ai or Cowork does.